"Can we just change the model name and ship?" asks a developer whose real estate listing assistant runs on Claude Opus 4.8. Around the model sit a long system prompt, several helper tools and a set of checks, each added to patch some earlier weakness.

A bare swap to Claude Fable 5 may not be enough. Claude Fable 5 behaves differently from Claude Opus 4.8 in several ways, and those differences might call for changes to the prompt or to the scaffolding, meaning the code and tools wrapped around the model. The move is also a good moment for a cleanup. With a capability gain of this size, the developer should go through each instruction, tool and guardrail in the listing assistant and decide whether it is still needed.